The STS path and the Kubernetes projected-token path are the two ways AWS workloads use Workload Identity Federation (WIF) to authenticate to the Claude API. The STS path calls AWS STS `GetWebIdentityToken`, works on Lambda, EC2, ECS, and EKS, and is the recommended one. The projected-token path has fewer configuration steps but works only inside a pod. Of those four platforms, EKS is the one that can choose either path, while Lambda functions, EC2 instances, and ECS tasks use STS.